The skip list for Claude prompt cache pre-warming (a `max_tokens: 0` request sent before real traffic) has four entries. With continuous traffic, where requests are no more than the TTL (the entry's lifetime) apart, the warm call is a pure extra write. With a small prefix, or one below the cacheable minimum, the cold-write penalty is negligible. A prefix that varies per request or user leaves nothing shared to warm. Warming many distinct prefixes speculatively costs a ~1.25× write each, which can exceed the latency saved.